Passing a sensitive role, assuming it, and changing the code that runs under it are three rights to withhold when you write an IAM policy for sessions' calls. The sensitive roles are the proxy's, the orchestrator's, and any role able to read the proxy's secrets or a disk belonging to a proxy, runner, or orchestrator, so leave `iam:PassRole` on them ungranted. CloudFormation actions and administrator-level policies like `AdministratorAccess` are ruled out as well. The policy in question belongs to the AWS identity of Claude Code's self-hosted Agent Proxy, enabled by an `identity: aws_credentials` entry in its secrets file.